**When JSON replaces text blocks in Python**

Text blocks in a tool result's `content` array don't always reach Claude in a Python Claude Agent SDK application. They are replaced by JSON when three things hold: the tool is served by a standalone MCP server or an in-process `mcp.server.Server`, the call is successful, and the result carries a non-empty JSON object beside `content`. That object is `structuredContent`. The in-process route passes the server in an `McpSdkServerConfig` and needs version 0.2.140 or later of the Python Agent SDK.